People who needed a prompt customized for a particular task gained a dedicated helper from Anthropic on May 10, 2024. The tool released that day was the Prompt Generator. It is the subject of one question in the evaluation set of the Claude Cookbook RAG (retrieval augmented generation) guide dated July 2, 2024, a set that reflects the Claude documentation as it stood then.